**Practice quiz with answers: administering Claude Enterprise with CMEK**

Assume a Claude Enterprise organization with a customer-managed encryption key (CMEK) in effect.

1. A script lists local session metadata through the Compliance API, but the messages endpoint returns 503 Service Unavailable. What CMEK condition explains this?
2. An admin turns on Claude in Slack. Will Claude handle requests there?
3. A member wants to share an artifact publicly and give a response a thumbs up. Which action is possible?
4. An OpenTelemetry collector shows no events from a scheduled task's cloud run. Is that expected?
5. A user clicks **Always allow** on a connector's skill. Which key encrypts the record?
6. Claude Code uses a custom `ANTHROPIC_BASE_URL`. Does CMEK apply to its operational telemetry?

**Answers**

1. The organization's key can't be used. It encrypts transcripts of sessions on users' machines, so transcript content isn't returned while metadata is still listed.
2. No. Claude declines them despite the admin's change.
3. Neither. Artifact sharing is limited to the organization, and response ratings are off.
4. Yes. Export from Cowork sessions in the cloud is off. In the unified Claude experience, which brings together chat and Cowork, that includes cloud runs of scheduled tasks and the cloud-run part of a chat.
5. Anthropic's key. The approval is saved with the connector's ID and the skill's name and version. Once an owner turns on skills from connectors, each connector's cached skill list (frontmatter such as name and description, plus file paths, sizes, and hashes) is also under Anthropic's key.
6. No, because Claude Code is connecting through an LLM gateway or proxy. Setting the environment variable `DISABLE_TELEMETRY` to `1` turns the telemetry off.